A ski resort compiles its snow and lift report at dawn through a scheduled deployment, the recurring job type in Claude Managed Agents. The agent idles while each weather-station query finishes. Jonas assumed he would have to delete the job and rebuild it to change that.

An update is enough. Async tools let the agent keep working while tool calls run, and scheduled deployments accept the `async_tools` field on both create and update. Jonas sets it to `{"type": "enabled"}` on the existing deployment. Each run's session copies the value, so the change applies from the next run; a session that already exists keeps the setting it was created with.

The API checks that the models support async tools when he turns them on. That check runs again if he changes the deployment's agent while they are on, for example when swapping in a summer hiking-report agent.